**Handling two unrelated event streams in parallel with Claude Code channels**

Consider CI alerts and chat messages that have nothing to do with each other and should be handled concurrently. Pushing both into a single Claude Code session won't achieve that, because the session queues its events and processes them in order. This applies to events from channels, the research preview MCP servers that forward outside events to Claude. The solution is to run separate Claude Code sessions for the independent streams.